The 2026 Agentic Coding Trends Report, published by Anthropic, describes what engineering teams learned about AI in 2025. According to the report, teams discovered that AI could handle entire implementation workflows. It names four kinds of work as part of those workflows: writing tests, debugging failures, generating documentation, and navigating increasingly complex codebases.